The Langfuse plugin is listed in the Claude plugin marketplace on claude.com. It provides a set of skills for working with Langfuse directly from Claude Code. Langfuse itself is the open-source LLM engineering platform, and it covers three areas: tracing, prompt management and evaluation. With the plugin installed, a developer can carry out Langfuse work from a Claude Code session.